**The last event of a deleted Managed Agents session**

Deleting a session in Managed Agents, the beta session API on Claude Platform, ends any event stream that is open on it. A client following that stream has no reason to wait for more, since the session will never emit another event. The deletion is marked by one final event whose `processed_at` records when the session was deleted, and its type is `session.deleted`.